A Model Context Protocol (MCP) server can be missing from the notice Claude Code shows at launch and still need you to sign in. Each server gets a single announcement, then drops out of the count on later launches until it has connected and once more requires sign-in. For a complete list of servers waiting on authentication, including ones already announced, run `/mcp`.